Trial and error is how the developer of a chess-coaching site has been finding usable Claude model names on Amazon Bedrock. She sends a request with one prefix, reads the error, and tries another.

The AWS CLI can answer the question directly. On the `bedrock-runtime` endpoint, a model is called by its inference profile ID: a prefix, a period, and the base model ID, as in `global.anthropic.claude-opus-5-5`. The prefix controls where AWS routes the request. This command prints the inference profile IDs that are callable from one region:

```bash
aws bedrock list-inference-profiles --region us-west-2
```

Put your own region in place of `us-west-2`, because the output describes what you can call from the region you name. AWS adds prefixes over a model's life, so a later run can show IDs that an earlier one did not.